A freelance developer knows her Claude Code plugin adds about 146 tokens to each session, but she can't tell which piece is responsible. Her plan was to delete components one by one and remeasure.

The per-component table from `claude plugin details formatter`, run in the shell, answers this in one pass:

```text
Per-component (rounded)
  component       always-on  on-invoke
  format-code           ~40        ~30
  lint-fix              ~50        ~30
  style-reviewer        ~40        ~40
  format-all           < 20        ~30
```

Each row is one skill, agent or command. The always-on column is its share of what gets added to every session where the plugin is enabled. The on-invoke column is the body, which loads only when that component runs and is paid each time a skill or agent fires. Reading down the always-on column, `lint-fix` contributes most to every session. The counts are rounded estimates.